Regulations, statutes and procedures bundled with a legal skill have a verification window that can lapse. In Anthropic's Claude for Legal repository, a freshness gate tracks this and warns when the skill is invoked. Licensing is handled by a separate gate, whose policy is aware of whether the deployment is personal, firm-internal or product-embedding. Both gates are part of the trust layer in the `legal-builder-hub` plugin.